On the server that runs a piano-practice coach there is no folder called `/memories`, and the developer wonders whether she must create one at the root of the disk before Claude can save notes about each pupil's pieces.

She doesn't have to. In the Claude API memory tool (`{"type": "memory_20250818", "name": "memory"}`, available on all Claude 4 and later models), `/memories` is a prefix. The handler, meaning the application code that runs the file operations Claude requests, maps that prefix onto real storage. A request for `/memories/repertoire.xml` could resolve to a file in a per-user directory or to a key in a database.

The mapping comes with a security requirement known as path traversal protection: the handler must restrict every memory operation to the `/memories` directory and reject any path that falls outside it.